**A colleague left last week and had shared several plugins with us. Do those die along with their membership?**

They don't. When someone leaves a Claude Team or Enterprise organization, the items they shared keep working for the people they shared them with.

Owners can see when this is happening. In **Organization settings**, the **Inventory** tab of **Plugins & skills** shows a notice with the number of former members who still share items. In the layout with a **Library** group, the notice is on the **Plugins** page. An Owner who wants to end the sharing selects **Review** in that notice and stops sharing the items, and everyone an item is shared with then loses access right away.